After copying a Kubernetes setup to test Claude sessions, Lucia, a site reliability engineer, notices several jobs sharing one container. Her team plans to connect the environment to production systems next week.

The deployment recipes for Claude Code self-hosted environments (public beta on Team and Enterprise plans) use `--capacity 4`, the runner flag that caps concurrent sessions. One container therefore serves up to four sessions at once from the same locked owner. That does not give each session its own isolated container.

Before connecting to production systems, Lucia chooses one of two fixes:

- Run the recipe at `--capacity 1`, with one container per session.
- Use on-demand runners, which also keep the environment secret off hosts that run sessions.

If she adds the Anthropic git proxy to a recipe, she must also change `--capacity` to `1`.